CloudTrail coverage on Claude Platform on AWS follows one rule: a request that passes through the AWS gateway can be captured, and a request that skips the gateway cannot. Claude Platform on AWS is the Anthropic-operated service you access through an AWS account. Some Claude Console pages send their requests to Anthropic directly, and AWS CloudTrail has no way to record those. The **Request higher limits** form is an example of a Console feature that does go through the gateway.